Claude in Claude.ai can opt for certain default fonts, colors and styles in outputs such as status trackers and reports. Users who want a differentiated look should request specific changes, since specificity drives better design. Two example requests are "Choose a color scheme that's unique and aesthetically beautiful—avoid standard blues and grays" and "Select typography that feels modern and confident, not generic corporate."